Someone who wants an agent to answer questions about their data can find a plugin for that job in the Claude marketplace. It works either on a demo or on data the user brings. Atlan makes the plugin, it is filed under the Data and Databases categories, and its name is Analytics Agent.